Gwen writes knitting patterns and sells them from her own website. She suspects that someone using an Anthropic product is copying her work, and she also wonders whether Anthropic's automated systems read her site and whether she can turn them away.

Two articles in the Anthropic Privacy Center at privacy.claude.com speak to her situation. Both are in the Commercial Customers collection, which is labeled for the API, the Console, and the Team and Enterprise plans.

To report the suspected copying, she reads "I think a user is infringing my copyright. How do I report it?" For her website, the article is "Does Anthropic crawl data from the web, and how can site owners block the crawler?" A crawler is a program that collects data from web pages, and this article covers both whether Anthropic crawls and how site owners block it.